What work is left when a directly contracted customer turns out to be eligible for Enterprise Frontier Safeguards (EFS)? The customer has none to do with Anthropic. The platform has more: it must mark the customer's user profile as eligible and then wait for Anthropic to decide. Eligibility and approval are separate, and the thing that establishes only the first is a match on Anthropic's EFS eligibility list.